**Q: I'm new to programming and saw JetBrains named in an Anthropic customer interview. It's the company behind PyCharm and Kotlin, right? How big is it?**

That's right. Anthropic's August 13, 2026 interview article, "Securing the frontier: How JetBrains evaluates and deploys Claude Fable 5," describes JetBrains as a builder of tools that developers use worldwide, and it names IntelliJ IDEA, PyCharm and the Kotlin programming language among them. On size, the same article says that JetBrains serves more than 12.5 million active users and 88 of the Fortune Global 100. Those figures are as given in the article on that date.